Code running in Claude Code's sandbox sometimes needs to decode a JSON Web Token from a credential file without seeing the real one. On Linux and WSL2, Claude Code can swap every verified token for a fake that keeps a valid structure. Candidates come from a built-in pattern or, when the entry has an `extract` regular expression, from its captures, which are then tested as tokens and not simply overwritten. Should none verify, the `onExtractNoMatch` field decides the result. To enable this, add `"decode": "jwt"` to a `mask` entry in `sandbox.credentials.files`.